**Why existing plugins pass but a new one fails in Claude Tag**

A plugin that's already on a Bundle can be resent without being checked again, because validation covers only plugins new to that Bundle. One refusal among the newcomers discards the whole update, including any removals in it. For an organization with restricted changes, adding may be impossible for every plugin. When a newcomer misses a condition for adding, Update Bundle Plugins in the beta Claude Tag API (Claude Enterprise organizations only) answers `400` with the error `plugin_not_available`.